**Starter text that keeps coming back**

A houseplant retailer's support agent maintains a document of recurring customer questions. Terraform created it with the line "No questions logged yet." The developer worries that Friday's apply will restore that line over a week of the agent's additions, and has been avoiding applies altogether.

The risk is real. Agents edit memory documents during sessions, and a configuration in the Anthropic Terraform provider that also manages a document's `content` can overwrite those edits. For a document that the agent owns, tell Terraform to ignore changes to that argument on its `anthropic_beta_memory` resource:

```hcl
resource "anthropic_beta_memory" "faq_log" {
  # other arguments omitted
  content = "No questions logged yet."

  lifecycle {
    ignore_changes = [content]
  }
}
```

Add the `lifecycle` block to each agent-owned document separately. Applies can then resume without Terraform acting on differences in `content`.